Live output from a Claude Managed Agents code review, such as the agent's messages, its tool calls and its status changes, reaches a TypeScript program as one sequence of typed events over server-sent events. The program loops over them asynchronously and picks a branch by `event.type`. In `@anthropic-ai/sdk`, the call that supplies this sequence is `client.beta.sessions.events.stream(session.id)`, in the beta namespace.

```typescript
import Anthropic from "@anthropic-ai/sdk";

const client = new Anthropic();
const stream = await client.beta.sessions.events.stream(session.id);
for await (const event of stream) {
  console.log(event.type);
}
```